Luis, a technical writer, has an automated job fix broken links in his docs repository every Monday. He looks at the main branch, sees no new commits, and assumes the job did nothing.

The job is a Claude Code cloud scheduled task, a saved prompt and set of repositories that runs in the cloud, currently in research preview. During a run, Claude pushes its work to a branch whose name is prefixed with `claude/`, unless the prompt directs it to push to another branch. Luis should look through the repository's branches for one starting with `claude/`. He can also open the run from the task's detail page, review the changes there and create a pull request.

If he would rather collect the fixes on a branch of his own choosing, he names it in the task's prompt, for example: "Push your changes to the branch `docs-link-fixes`."